**Q: I'm leaving the Map example in my Claude Desktop config long term. It stays on the version I first installed, doesn't it?**

It doesn't. The config entries for the example MCP App servers launch them with `npx`, and that fetches the latest published version on each run. For a quick trial that's fine, but an entry you intend to keep should name a specific version. Add it after the package name in `claude_desktop_config.json`:

```json
{
  "mcpServers": {
    "map": {
      "command": "npx",
      "args": ["-y", "@modelcontextprotocol/server-map@2.0.1", "--stdio"]
    }
  }
}
```

The same advice covers the Customer Segmentation, ShaderToy, and Sheet Music entries, since they also run through `npx`.